Someone working in the Code tab or in Cowork, both sessions run by the Claude Desktop app, recovers from a rejected API key by signing in again from the app itself. This applies when the Console admin has switched API key authentication off. Claude Code (v2.1.169 or later) words its hint for these Desktop sessions as "Your organization has disabled API key authentication · Sign in again with your claude.ai account".